`envHelper` and `envHelperTtlSec` are subfields of `managedMcpServers`, added for third-party (3P) deployments in Claude Desktop v1.21459.0 (2026-07-14). They let a managed stdio MCP (Model Context Protocol) server load its environment variables from a helper executable. The administrator provides that executable, and the feature applies to managed servers that use stdio.